For real-time audio+video muxing where sync matters, or for a small project that benefits from a simpler implementation, a Zoom streaming client can receive every media type over a single media WebSocket. The signaling WebSocket for authentication and control remains a separate connection. The partner-built Zoom plugin for Claude in the anthropics/knowledge-work-plugins repository points to those two cases for this Zoom RTMS option, known as Unified Mode.